# Briefing: request budgets and paging in the Asana REST API

This briefing follows the asana-api skill's reference in Anthropic's claude-tag-plugins repository.

**Rate limits.** Limits apply per workspace + token. The figures are 150/min free, 1500/min paid and 60/min for search, and a cost-based limiter operates as well. A `429` response carries a `Retry-After` header.

**Batching does not save quota.** The Batch API, `POST /batch`, bundles up to 10 sub-requests, called actions, into one call. Every action is counted separately by the standard per-minute limiter and by the concurrent request limiter, so 10 actions consume 10 requests. If any action would exceed limits, the whole batch returns `429`. Actions go in `data.actions[]`, each shaped `{relative_path, method, data?, options?}`, and the reply is an array of `{status_code, body, headers}` in request order.

**Paging.** Collection GETs take a `limit` from 1 to 100 and an opaque `offset` taken from `next_page`. Search does not paginate.

**The audit log keeps streaming.** `GET /workspaces/{workspace_gid}/audit_log_events`, an Enterprise feature, returns the organization's audit trail and streams via `next_page` even when it is momentarily empty. Its params are `start_at`, `end_at`, `event_type`, `actor_type`, `actor_gid` and `resource_gid`.

**Fields per response.** Without `opt_fields`, each record is compact and holds only `gid` (the string identifier), `name` and `resource_type`. Passing `opt_fields` as a comma-separated list adds more, reaching relations with dot-notation like `assignee.name` and grouping with `(a|b)`. It belongs in the query string on a GET and in an `options` object next to `data` on a POST or PUT. The related `opt_pretty=true`, which indents JSON, is meant only for development.